**A/B testing the hint text on my schema fields with Claude Haiku 4.5. Will each variant pay the slow first-request penalty?**

Not if `description` is the only thing that differs. Claude Haiku 4.5 and the other Claude 5.5 and earlier models cache the grammar compiled from a structured outputs schema, and a change limited to `description` fields doesn't invalidate that cache. Going from the first version of this property to the second is safe:

```json
{ "type": "string", "description": "Customer email" }
```

```json
{ "type": "string", "description": "The address the customer wrote from" }
```

Keep the variants structurally identical. Once a variant changes the schema's structure, the cached grammar is invalidated. The same happens if the request also uses tools and you change the set of tools.